Sparklines, advanced conditional formatting and sophisticated chart styling are advanced spreadsheet features, and Claude relies on a software package to produce features of that kind. A user who wants small trend charts inline in an invoice dashboard, for instance, can switch these capabilities on with one word in the request. The word to include in the prompt to Claude is "xlsxwriter," the name of a Python package for spreadsheet files.